**Worked example: logging a settlement offer with `/matter-update`**

Suppose an in-house lawyer uses the `/matter-update` skill from Anthropic's litigation-legal plugin to record that the other side has sent a settlement offer. The matter's `materiality` field currently reads `monitored`, one of the four values the skill allows alongside `reserved`, `disclosed` and `none`.

A settlement offer made or received is a Strategy event, so the skill has Claude put this prompt to the lawyer, with the current value filled in:

> "Settlement activity often triggers materiality reclassification. Current: `monitored`. If the offer, counter, or acceptance moves exposure or shifts from contested to probable-and-estimable, reclassify."

The lawyer concludes that the offer leaves exposure where it was and that the matter remains contested. Staying quiet would not be enough, since the skill accepts `no change` only when it is explicit. The lawyer therefore answers `no change` and gives a one-sentence reason.

The entry drafted for the matter's `history.md` follows the skill's template, with a dated heading and a paragraph summary, and it captures the materiality answer:

```markdown
## [YYYY-MM-DD] — Strategy: Settlement offer received

[Paragraph summary.]

**Materiality check:** no change
**Reasoning:** The offer does not move exposure and the matter remains contested.
```

No field changed in this example, so the "Fields changed" block is omitted. Had the lawyer reclassified, the check line would read "changed from X to Y" with the two values, and the block would list the field in old → new form. The entry is placed at the top of the file, directly under the `---` after the header, because the most recent event comes first.